Mei fixed a typo-level bug in a popular open-source charting library on GitHub. She has no push access to the project's repository, so she sent a pull request from her own copy. Claude was following up on it until a maintainer left a review, and then the follow-up ended.

That follow-up is a watch: Claude Code's ongoing work on a pull request, started after `/ship`'s review or by typing `/steward`. On GitHub, no watch can start when two conditions hold together: you can't push to the repository that the pull request goes to, and another person has commented or reviewed. If both become true while a watch is running, the watch ends, which is what the maintainer's review caused.

Typing `/steward` won't bring it back while both conditions hold. Mei can still use `/ship` to have Claude review her change.